**Worked example: fixing an iOS screen in the Claude Desktop Code tab**

Mara develops an iOS app on a Mac. She has a design spec as a PDF, a screenshot of a misaligned button, and a second, unrelated bug. She works in the Code tab, which is Claude Code inside the Claude Desktop app.

She starts a local session and attaches both files, since Desktop accepts images and PDFs. The Claude Code CLI accepts images, by paste or drag. She then types `@` and picks the view file from autocomplete. The CLI autocompletes file mentions as well, and the one gap in Desktop is the first message of a cloud session.

Mara describes the fix in words. Desktop doesn't offer autocomplete-style inline completions, so the work proceeds through conversational prompts and explicit code changes. After Claude replies, Desktop can suggest her next prompt.

To test the app, Claude uses the iOS Simulator pane, which opens automatically in Desktop. From the CLI, Claude would drive the simulator via computer use, the feature that lets Claude open apps and control the screen. CLI users enable it via `/mcp` on macOS. Desktop offers app and screen control on macOS and Windows, but Computer Use isn't yet available in the Linux desktop app, which is in beta.

For the second bug she opens another session, which appears as a tab in the sidebar, and runs it in its own worktree to isolate it. The CLI equivalent is a second terminal with the `--worktree` flag:

```bash
claude --worktree
```